**Q: I can't fully isolate credentials from scripts in my Managed Agents setup. How do I stop a script from approving its own tool call?**

Keep your own record of what the user decided. In the reference custom tool loop for Claude Managed Agents (beta, TypeScript SDK), the first processed `user.tool_confirmation` event counts as the decision, whoever sent it. A script that can use an API key, a Claude API access token or a self-hosted worker's cloud credentials could send that event itself.

When those credentials can't be kept away, change the client in two ways:

1. Record your user's answer before you send the `user.tool_confirmation`.
2. Run an `ask` call, meaning one whose `evaluated_permission` is `"ask"`, only if that record allows it.

An allow that a script sent then has no matching record, so your client doesn't run the tool.